**How to run five reasoning-only checks from the math-olympiad plugin**

These checks come from verifier_patterns.md in the math-olympiad plugin (anthropics/claude-plugins-official), written for a verifier that can reason but has no tools. Each entry begins with the situation that calls for it.

1. **You have a problem statement and have not started solving.** Use Pattern 60, "Easiest-interpretation trap". List 2–3 readings of the statement and flag the one that makes it trivial, because olympiad problems often plant an easy misreading.
2. **The proof uses an identity.** Use Pattern 23, "Formula's scope never stated". Find where the identity first appeared, record the assumptions standing there, and test whether they still hold where it is applied. You are looking for a special-case result that the author silently generalized.
3. **The proof diagonalizes against a class C using a property P.** Use Pattern 35, "Count quantifiers before diagonalizing". Decide whether certifying P is an ∃-statement ("there exists") or a ∀-statement ("for all"). Put the diagonalization into a formula and count the alternations. A witness that takes ∀∃ to describe means the argument has jumped a level in the hierarchy.
4. **The proof calls one statement "strictly stronger" because its domain is smaller.** Use Pattern 58, "Quantifier direction on domain size". Speak the statement aloud with its quantifier explicit, and check whether it is ∀ or ∃ before accepting the claim.
5. **The general version of the key lemma is false, yet the specific conclusion survives numerically.** Pattern 40, "One-line-proof-too-clean", reads this as hidden structure. Find that structure, because the real proof goes through it and not through the false lemma.